**Using Claude on a Word, Excel, or PowerPoint file opened in Google's editors**

An Excel workbook opened in Google Sheets is still an Excel file, and Google does not run extensions in it. The same holds for Word files in Docs and PowerPoint files in Slides. Conversion solves this: choose File > Save as Google Sheets (or Save as Google Docs, or Save as Google Slides), switch to the newly created file, and open Claude there. The step is needed because the beta Claude for Google Workspace sidebar runs only in Google's own Docs, Sheets, and Slides files.